New chats leave a record among an organization's activity events, and the record names the chat by ID. One example of such an `Activity` record in the Compliance API Activity Feed has an `activity_...` `id`, a `created_at` of `2026-04-10T08:09:10Z`, a `claude_project_id`, an `organization_id`, an `organization_uuid`, and an `actor` of type `user_actor` with `email_address`, `user_id`, `ip_address`, and `user_agent`. Two fields in that record say what happened and which chat it concerns: the event type `claude_chat_created` and the `claude_chat_id`.

```json
{
  "type": "claude_chat_created",
  "claude_chat_id": "claude_chat_01CdEfGhJkMnPqRsTuVwXyZa"
}
```